**Is there a `/summary` path or a totals field for Security posture in the Compliance API? I only need two numbers.**

Neither exists. The endpoint has no subresources, and its response contains no score or counts, overall or per group. You derive them from `controls`. To follow the rule of the Security posture page's summary line, count entries rated `passed` as passed. The total is entries rated `passed`, `failed` or `not_attested`, excluding any whose `status` is `attestation_not_enabled`. Entries rated `descriptive` belong to neither number. In Python, with `posture` as the parsed response:

```python
counted = [c for c in posture["controls"]
           if c["rating"] in ("passed", "failed", "not_attested")
           and c["status"] != "attestation_not_enabled"]
total = len(counted)
passed = sum(c["rating"] == "passed" for c in counted)
```

Your figures can still differ from the page's, for example because the response omits some controls.